**Making a finished Claude plugin available to the public**

To let users of Free, Pro, Max, Ultra, Team, and Enterprise plans add a plugin on claude.ai, a developer submits it to the place where those users look for plugins and connectors. Claude has a built-in catalog for finding and adding both. That catalog is Anthropic's directory, and its address is claude.ai/directory.